**Q: Cowork and the BAA: covered or not? I've heard both answers.**

Both answers can be right, because it depends on where Cowork runs. On a HIPAA-ready Claude Enterprise plan, Cowork in Claude Desktop is eligible under Anthropic's Business Associate Agreement (BAA) only with the HIPAA configuration applied. That is the configuration the Primary Owner applies to Claude Code (local mode) and Cowork (local mode), and it is a separate step from enabling HIPAA for the organization. Cowork in the cloud is not covered under the BAA. If your organization enabled HIPAA and stopped there, Cowork isn't covered in either place.